An implicit request is one of the edge cases that Claude might misclassify in ticket routing, and it matters for classifiers such as Anthropic's `claude-haiku-5-5` example. The customer states a need indirectly: "I've been waiting for my package for over two weeks now" might be a request for order status. The solution is to provide real customer examples of such requests along with the underlying intent. When intents are particularly nuanced, the prompt should also say what sets each one apart, so that Claude can apply the same distinction to other tickets.